Over a few months, a bioinformatician finds that she has drifted into asking AI for everything, including the interpretation work that she once considered her own. She never decided to do this, and she has nothing to compare her current practice against.

The key takeaway of "Come up with starting use cases for AI," a lesson in the Claude Academy course AI Fluency for Scientists (beta), gives her a remedy in three parts. First, know which work you want AI to help with and which work you will keep. Second, write it down. Third, update it as you learn more. She can list interpretation among the work she keeps, and revise that written division as her experience grows.